**I'm designing a nightly sync that makes Claude Enterprise match our staff records, with role changes and deletions. Are any accounts off limits to it?**

Yes, anyone who holds one of the three administrative roles: `owner`, `membership_admin` or `primary_owner`. The Admin API can neither change such a member's role nor remove them from the organization.

The restriction also applies in the other direction, so your sync can't hand out those roles. `POST /v1/organizations/users/{user_id}` returns 400 both when the target member holds an administrative role and when the request tries to assign one. These roles are managed in claude.ai organization settings.

Member reads include a `role` field, so have the job check it, skip administrative members, and report them for a person to handle in those settings.